Dana maintains a grocery chain's commerce assistant in two forms, one built on the Agent SDK and one hosted. She wants to change the model and its effort level, and she is unsure whether one edit covers both.

In Anthropic's anthropics/commerce-agents repository, each path takes these values in its own place. The Agent SDK runtimes copy `config.model` and `thinking_effort` into the options, so on that path she edits the config. The hosted manifests set `model.id` and `model.effort` themselves, so on that path she edits those fields in the manifest.

As for which values to use, the commerce-architecture skill of the commerce-builder Claude Code plugin gives no fixed answer. It says, "Choose the values with your own evals." The plugin's `/author-commerce-evals` command builds an eval suite with a runner, the first ten cases against your own catalog, and a replay gate for CI.